A landscaping firm with twelve crew leads has subscribed to a quote-writing product built on the Claude API. The product's invite flow creates a login for each crew lead, and a developer is about to hook Anthropic's customer registration into that same flow.

That hook would register at the wrong level. User profiles attribute requests to an end customer, and a company that is the customer gets one profile, not one for each person who works there. The landscaping firm therefore needs a single `POST /v1/user_profiles` call, made once for the firm.

The returned `uprof_` ID belongs on the firm's customer record, because the call isn't idempotent. All twelve crew leads' requests then carry the same ID, either in the `anthropic-user-profile-id` header or through the SDK's `user_profile_id` argument. Inviting a thirteenth crew lead requires no new profile.